Ample Computer lets Claude deploy and host websites, web apps and APIs, according to the plugin's Claude marketplace listing. When the user makes a change, Claude can update the hosted project. Each app can also be given a name the user will remember, which appears in its web link in the form `yourapp.ample.run`.